`Could not resolve authentication method` in Claude Code means that no credential reached the API client, so the fix includes checking where credentials are set. Confirm that `ANTHROPIC_API_KEY`, `CLAUDE_CODE_OAUTH_TOKEN`, or your cloud provider credentials exist in the environment that launches the worker, and not only in your interactive shell. To verify, open an interactive Claude Code session in that same environment and run:

```text
/status
```

The output shows which credential source resolves there.